**Q: I'm auditing inpatient GI cases. My colleague says Claude's ICD-10 connector groups procedure codes by their first character. Should I filter on that?**

Look at the second character instead. The `get_by_body_system` tool in Claude's ICD-10 connector retrieves ICD-10-PCS procedure codes for an anatomical system using the body system character, and that character is usually the second one in the code. "D" stands for Gastrointestinal and "0" stands for Central Nervous System. In the code "0DTJ4ZZ", the leading character is "0", but the "D" in second position is what marks it as gastrointestinal. For your audit, ask Claude for the procedure codes under body system "D".